**How long do we have left on Claude Opus 4.5?**

*I'm planning our migration work and heard Opus 4.5 was deprecated. What's the deadline, and what should we move to?*

The deprecation was announced on November 23, 2026, and retirement on the Claude API is scheduled for January 22, 2027. Treat that second date as your deadline. Both identifiers are affected, `claude-opus-4-5-20251101` and `claude-opus-4-5`, so search your code and configuration for each of them. Anthropic's recommended migration target is Claude Opus 5.5. The January date is specific to the Claude API. For workloads on other platforms, look up the dates that apply on the Model deprecations page.